`fibonacci.txt` is the output file of the Claude Managed Agents (beta) quickstart run. A single user message asks for a Python script that saves the first 20 Fibonacci numbers there. The `claude-opus-5-6` agent writes the script, runs it in the sandbox and verifies the file. The printed event stream looks similar to this:

```text
I'll create a Python script that generates the first 20 Fibonacci numbers and saves them to a file.
[Using tool: write]
[Using tool: bash]
The script ran successfully. Let me verify the output file.
[Using tool: bash]
fibonacci.txt contains the first 20 Fibonacci numbers (0 through 4181).

Agent finished.
```